**Q: I assume Claude goes back and rewrites old entries in the Activity tab of the crm-autopilot lightweight CRM when things change?**

That assumption is mistaken. The crm-autopilot skill in Anthropic's Small Business plugin makes the Activity tab append-only: new rows are added, and history is never edited. The skill's reason is that this tab is the record the owner relies on when they cannot remember what was agreed.

Each row in the tab records Date, which is when the activity happened and not when it was logged; Type, which is email, call, meeting or note; Contact; Deal; a Summary of three to five lines; and Next step set, which is yes or no.